Short-lived tokens expire, so something has to replace them while a workload keeps calling the Claude API. Under Workload Identity Federation, the application does not write that logic: it constructs a client with no API key and issues its usual calls. A fresh exchange of the identity provider's JWT happens ahead of expiry, and every request carries the resulting Anthropic token. Developers turn to the raw token-exchange HTTP request when they debug or work in a language lacking SDK support. Otherwise, the component that does this work is the Anthropic SDK.